Marcus is building a desktop app in which an agent reorganizes a user's project folder. He wants his own code to decide on tool calls, for instance by showing a dialog with Allow and Deny buttons. His first attempt was a line in the prompt telling the agent to ask nicely before acting.

The Claude Agent SDK has an option for this job: `canUseTool` in TypeScript, `can_use_tool` in Python. It takes an approval callback, meaning a function Marcus writes, and it is how an application handles tool approval requests. He supplies the callback in the options object passed to the session, which is `Options` in TypeScript or `ClaudeAgentOptions` in Python.

Two neighboring options cover different ground. `allowedTools` / `allowed_tools` pre-approves the listed tools, and `permissionMode` / `permission_mode` controls what the agent can do without approval.